Product managers and designers who want a prototype that matches their company's brand and is ready for production, without writing any code themselves, are the intended users of a feature in StackBlitz's vibe coding tool, Bolt. StackBlitz calls it the design system agent and developed it with the Claude Agent SDK, the set of tools for building agents on top of Claude Code.